**Worked example: one student's route through the Claude Community**

Consider a university student who has built a small study tool with Claude and wants to get more involved. Anthropic's Claude Community offers several steps that this student could take, and the example below walks through them.

The student might begin by looking at the kinds of events that the Claude Community page has listed. A Claude Demo Night, such as the one listed for Fukuoka, or a Claude Meetup, like those listed for Kagoshima and Sendai, would be a place to meet other builders. The listing also included a Claude Coworking Day and a Claude & Coffee (Women in Tech) / Holiday Edition in Barcelona, Claude for Everyone in Bangalore, the Bhopal workshop "Claude AI for Creators and Filmmakers", and the Halifax workshop "Make More Time To Be Human Using Claude."

Next, the student could share the study tool itself. Anthropic invites people to share projects they have built with Claude, and shared projects are considered for a feature on Claude's social channels or in its marketing. Whether the tool is chosen is not guaranteed.

Finally, a student who wants to lead rather than only attend could join a Claude Campus Program. That program exists for leading AI initiatives that students drive, and Anthropic provides support to those who take it on.